A core facility manager keeps re-explaining the same sequencing quality-check routine to every new student, and when a colleague goes on leave, nobody can continue the half-finished analysis. On Team and Enterprise plans, Claude Science (beta) in Claude addresses both problems.

For the handover, a member can share a new analysis, or a project moved from the standalone Claude Science app, so that teammates can explore the results and pick up where that person left off. For the repeated routine, the manager can build the pipeline once and bundle it as a plugin that teammates run on their own data. An admin may need to turn these features on, and they may not be available to every organization. After a moved project is shared, later work from the standalone app can't be brought into it by adding again.